**Doesn't the context shrink as soon as I request the summary?**

*I trigger background compaction on Claude when the window is nearly full, figuring the request itself frees space.*

Sending the request frees nothing. With background compaction (Claude API beta, `compact-2026-09-04`), the conversation continues on its full, unsummarized history while the summary is written, and every new turn makes that history longer. It gets shorter only at the swap, when the returned compaction block replaces the messages you sent.

Start the request earlier, while the context window still has room for whatever turns arrive before the block does. If your app might add three more exchanges during that wait, all three have to fit on top of the full history.